The `type` key inside the `actor` object of a Claude Code Analytics API record determines which identifier follows. A `user_actor` comes with an `email_address`, while an `api_actor` comes with an `api_key_name`. Outside that object, the record's `organization_id` field gives the UUID of the organization. An excerpt from a record for a user looks like this:

```json
"actor": {
  "type": "user_actor",
  "email_address": "developer@example.com"
},
"organization_id": "dc9f6c26-b22c-4831-8d01-0446bada88f1"
```